**Q: When the user resizes my window in a Zoom Custom UI app on Windows, what should happen to the video tiles?**

The Custom UI example for the Zoom Meeting SDK on Windows, found in the Zoom plugin in Anthropic's knowledge-work-plugins repository, redoes the layout in response to two triggers: `onLayoutNotification` and the Win32 `WM_SIZE` message. Its `LayoutVideoElements()` function reads the window's current client area and first resizes the video container, the object holding the video elements, so that it fills the window:

```cpp
RECT clientRect;
::GetClientRect(hMyWindow, &clientRect);
int totalWidth = clientRect.right - clientRect.left;
int totalHeight = clientRect.bottom - clientRect.top;

// Resize container to fill window
pVideoContainer->Resize(clientRect);
```

With the container resized, the function computes a new rectangle for the active speaker element and for each gallery element, and applies it by calling `SetPos` on that element.